**Q: What's Claude for Research Labs?**

Claude for Research Labs is one of the products and programs that Anthropic lists for higher education. It connects Claude to the databases and files that your research depends on. Anthropic makes three claims about how Claude works in that setup: it holds context across a long conversation, it helps you spot gaps in the evidence, and it drafts sections that are grounded in what those connected databases and files contain.